A graduate student runs `/login` in Claude Code and waits for a browser window that never appears. The terminal shows a web address with this notice above it:

```text
The browser can't return the sign-in to Claude Code automatically. After you sign in, paste the code shown.
```

He is about to start hunting through his machine's settings, but nothing has to be repaired first. Claude Code couldn't open the port on `127.0.0.1` where the browser normally returns the sign-in result, so it carries on without that port and opens no browser itself.

He finishes by hand. He opens the URL shown under the notice in a browser and signs in, and the browser then displays a code. He pastes that code into Claude Code at the `Paste code here >` prompt, and the sign-in continues from that point.